`--disallowedTools` carries denies into a Claude Code start, and the `hipaa-default` mod, for organizations under HIPAA, treats them by the kind of start. They count as managed where Claude Desktop starts Claude Code through an SSH host's own launcher or where `--managed-settings` cannot be read. At any other start by Claude Desktop, such a deny holds a mod's own call where it holds the model's, and leaves a hook's call and a watch's poll alone, except for calls to Claude Desktop's Terminal.